A missed handoff is a conversation that called for a human agent but stayed with the chatbot. Teams running customer support on Claude should track these misses against the conversations that Claude passed to a person correctly, and aim to get escalation right at least 95 percent of the time. This measure of Claude's ability to spot the need for human intervention and act on it goes by the name escalation efficiency.